An Enterprise Frontier Safeguards (beta) setup on Claude Platform on AWS involves two region choices, and Anthropic's recommendations for them differ:

| Resource | Recommended region |
| --- | --- |
| Amazon S3 bucket | `us-east-1` |
| Workspace **AWS region** setting | `us-east-2` |

The `us-east-2` recommendation exists to avoid network transfer costs, and following it isn't required. Whatever region the workspace receives is final, because it can't be changed later.